**We run delivery vans, and some of them are electric. Am I right that the MyGeotab MCP plugin for Claude covers charging too, and not just where the vehicles went?**

Yes, EV (electric vehicle) charging is on the list. According to its listing in the Claude marketplace, the MyGeotab MCP plugin lets you monitor vehicles and analyze trips and driver behavior across your fleet in MyGeotab. The listing also says you can keep track of five further areas: safety exceptions, diagnostics, maintenance, EV charging and compliance. The plugin brings this information into Claude as live data from MyGeotab, so vehicle activity, driver behavior and charging all fall within the scope that the listing describes.